Imagine a team rule that an engineer reviews every tool call before the agent runs it. In Claude Managed Agents (beta), two permission policies can bring a call to that engineer, but only one does so every time. `auto` asks in some cases, yet it can also let a call run with no approval, which breaks the rule. The policy that satisfies the rule makes each call wait for approval, and its name is `always_ask`.